**Where to rerun a job that needed your answer**

An interactive Claude Code terminal session is the place to restart a server job that ended because it needed input you couldn't give. The situation arises in claude.ai chats and Claude Code cloud sessions: Claude says the job's question caused its cancellation. That report means you can't reply from that chat or session, so move to the terminal. The jobs in question are MCP tasks, which are Model Context Protocol tool calls that the server answers with a task for long-running work.